The Claude API offers a feature called citations that grounds Claude's responses in documents you supply with the request. For each claim it supports, the feature returns the exact passage from your documents that backs the statement. Those passages serve two purposes: you can check an answer against the material it came from, and you can show the sources to the people who use your product. Citations is a stable feature and works with all active Claude models.